Having the day's priorities ready at the start of the workday is the goal of one workflow that Austin Lau of Anthropic's growth team runs in Claude Cowork. To get there, Cowork works on a schedule and gathers material overnight from three kinds of input: ad platforms, Gmail, and Slack. Lau demos this scheduled morning briefing in "How Anthropic's marketing team uses Claude Cowork", an Anthropic webinar offered on demand.